**Making a memory update conditional**

A memory update in the beta Memories API for Claude Managed Agents memory stores goes through unconditionally unless the caller attaches a condition. A caller who wants the change applied only when some condition holds can supply one, and at present there is a single supported kind, `content_sha256`. The optional object that expresses this condition is `BetaManagedAgentsPrecondition`.